The PaperOffice listing in the Claude marketplace suggests five requests to try with its document management plugin: "Which supplier invoices are due this month?", "Find our lease agreement and tell me the last day for notice.", "Check this delivery note against the order.", "Start our approval workflow for the new invoices." and "Redact the personal data in these HR files before I share them."